A university professor wants to run her own study of a drug with no company behind it. She is unsure whether she must file with the FDA first, and what the filing and safety reports would involve.

The clinical-trial-protocol skill in Anthropic's anthropics/healthcare repository points Claude to six FDA resources for the IND (Investigational New Drug) process. They cover 21 CFR 312, an IND overview, IND content and format, IND safety reporting requirements, sponsor-investigator INDs, and determining when an IND is required.

Two fit her case closely. "When IND Required" is for determining IND necessity, and "Sponsor-Investigator IND" is for academic or investigator INDs. If her product were a biologic, the relevant entry would be "CBER INDs", the biologics IND guidance, which the skill lists under the BLA (Biologics License Application) pathway instead.